Every service at a network-monitoring company builds its Claude requests from one shared template, and the template switches on context editing. An engineer wants the outage-diagnosis agent to stop uploading its entire tool loop on each turn.

Message threads fit that goal. In this Messages API beta (header `message-threads-2026-08-12` on every request), the first call carries `"thread": {"type": "create"}` and later calls send only new messages. The template needs a review first, because threads don't support context editing. The single exception is `clear_thinking_20251015` with `keep: "all"`.

If the template uses exactly that setting, it can stay. Any other context editing setting, including `clear_thinking_20251015` with a different `keep` value, forces a choice: remove it from the agent's requests, or keep it and send the full conversation without `thread`.